Hannah manages storage for a video studio. She wants Claude Code sessions to upload and tidy files in S3, but she worries that a session could open a file to outsiders or lift a retention lock on finished masters.

Her sessions reach AWS through the self-hosted Agent Proxy, which signs their requests as its own AWS identity when a secrets file entry has `identity: aws_credentials`. The permissions on that identity decide what sessions can do on the entry's hosts, so Hannah leaves the sharing rights out of its policy.

The identity should not be allowed to set resource policies or object ACLs (access control lists). It should not share resources or export data. It should also be unable to change or bypass S3 Object Lock retention and legal hold settings. She grants only the calls that the upload and cleanup work needs.